**Withdraw or wait: getting a Claude payment back after contesting it**

Contesting a Claude plan charge through your bank causes the funds to be pulled back at once, and that leaves the Claude Support team unable to issue a refund in the meantime. A customer in this position can stay with the bank's process through to its resolution. Alternatively, withdrawing the claim at the bank lets Support go ahead with processing a refund. The restriction lasts as long as there is a pending dispute on the payment.